**I figured a thinking block that fails Claude's prefix check is always either rejected or thrown away, and never charged. Is there a third outcome?**

There is. On some Claude models, and only when the request leaves `thinking.block_binding.prefix_mismatch_behavior` unset, a block that failed the check can be let through. Claude reads it unchanged, and it is billed. The prefix check is the test that the content before a thinking block still matches what the block recorded.

With the `thinking-binding-controls-2026-08-01` beta header, the response reports this case in `input_transformations` as type `thinking_mismatch_allowed`, reason `prefix_binding_mismatch`. The underlying cause is the same as for a `thinking_dropped` entry with that reason: something earlier in the conversation changed, and the change is yours to find and fix.